**Retry logic for very large local sessions**

Retry code for Claude Enterprise local session transcripts needs opposite rules for two Compliance API errors that very large sessions can cause. If the messages endpoint answers 400 and says the page is too large to read, do not repeat the request. If it answers 429 because the server is busy reading large transcripts, repeat it exactly, including any `page` cursor, after pausing for the seconds given in `retry-after`. This 429 is unrelated to an organization going over its rate limit, and it is identified by `error.details.error_code` equal to `transcript_read_server_busy`.